On Google Cloud (Anthropic managed), the List Skill Versions endpoint is reached through `claude.googleapis.com`. The URL includes the project, the `global` location and the workspace ID, followed by `invoke/v1/skills/$SKILL_ID/versions`. Authentication uses a bearer token, which the command obtains by running `gcloud auth application-default print-access-token` inside the `Authorization` header.

```bash
curl https://claude.googleapis.com/v1/projects/$ANTHROPIC_GOOGLE_CLOUD_PROJECT/locations/global/workspaces/$ANTHROPIC_GOOGLE_CLOUD_WORKSPACE_ID/invoke/v1/skills/$SKILL_ID/versions \
    -H 'anthropic-version: 2026-10-21' \
    -H "Authorization: Bearer $(gcloud auth application-default print-access-token)"
```